**Q: Once the Prior Authorization Review skill has located a Medicare coverage policy for the service, how does it get the actual requirements?**

A: That happens in Step 4 of the skill's Intake & Assessment subskill (anthropics/healthcare), and only if a policy was found during the earlier validation step. Claude retrieves the details of the LCD or NCD, the Medicare coverage policy types the skill uses, with a CMS Coverage MCP Connector tool:

```python
lcd_details = cms_lcd_details(
    lcd_id="[LCD_ID]",
    include_codes=True
)
```

From the result, Claude extracts four items: the coverage criteria that must be met, the covered indications (diagnoses), the documentation requirements, and the exclusions. It then displays "Policy details retrieved: [Policy ID] - [Title] with [N] coverage criteria".